**Q: I assumed RAG always means vector search. So when I ask the LlamaIndex multi-document example from the Claude Cookbook for an overview of a city, it's still just pulling from the vector index, right?**

Not inside the city agent. The "Multi-document agents" notebook (Python, published March 2, 2024, LLM set to Claude Opus 5.5) gives each city's `ReActAgent` a second tool, `summary_tool`, backed by a `SummaryIndex` instead of a `VectorStoreIndex`:

```python
QueryEngineTool(
    query_engine=summary_query_engine,
    metadata=ToolMetadata(
        name="summary_tool",
        description=(f"Useful for summarization questions related to {wiki_title}"),
    ),
)
```

Summarization requests go there. In the logged run, "Summarize about the sports teams in Boston" reached the Boston agent, and "Give me a summary on all the positive aspects of Chicago" reached the Chicago agent. Both agents called `summary_tool` and left `vector_tool`, the tool for specific context, unused.